**The Revenue-by-Product Chart in the Initiating-Coverage Skill**

Anthropic's `anthropics/financial-services` repository on GitHub contains an equity-research plugin with a skill named initiating-coverage. Task 4 of that skill, Chart Generation, produces the charts for the report. Its Step 3, "Create Mandatory Charts," supplies Python code for the charts marked mandatory. They include revenue by product as a stacked area (chart_03), revenue by geography as a stacked bar (chart_04), and a heatmap of discounted cash flow (DCF) sensitivity (chart_28).

Chart_03 piles each product's revenue on top of the previous one, so the upper edge traces total revenue. One matplotlib call draws it on a 10x6 figure:

```python
fig, ax = plt.subplots(figsize=(10, 6))

ax.stackplot(years, product_a, product_b, product_c, product_d,
             labels=['Product A', 'Product B', 'Product C', 'Product D'],
             colors=['#1f77b4', '#ff7f0e', '#2ca02c', '#d62728'],
             alpha=0.8)
```

The horizontal axis reads "Year", the vertical axis reads "Revenue ($M)", and the title is "Figure 3 - Revenue by Product/Segment (2020-2029E)".

The series mixes historical and projected years, so the chart marks the boundary with a dashed gray vertical line, which the example places at 2024. A gray label sits just to its right, at 95% of the upper y-axis limit:

```python
ax.axvline(x=2024, color='gray', linestyle='--', linewidth=1, alpha=0.5)
ax.text(2024.2, ax.get_ylim()[1]*0.95, 'Projected →',
        fontsize=9, color='gray', ha='left')
```

The function finishes by tightening the layout, writing a 300 DPI PNG on a white background, closing the figure and printing a confirmation. The example functions for charts 04 and 28 end the same way with their own filenames.

```python
plt.tight_layout()
plt.savefig('chart_03_revenue_by_product_stacked_area.png',
            dpi=300, bbox_inches='tight', facecolor='white')
plt.close()
print("✓ Created: chart_03_revenue_by_product_stacked_area.png")
```